In the Adeyemi household, one mobile number has been used whenever somebody signed up for Claude: first by a parent, then by two adult children. When the other parent tries to create an account with it, an error says the number was used too many times.

The family has reached a limit in Claude's phone verification. A maximum of three Claude accounts can be verified with the same phone number. An error stating that the number is already in use, or was used too many times, means three other Claude accounts have already been verified with it. The fourth person can enter a different number that hasn't been used for verification yet, or the family can log in to one of the three accounts and ask Claude's Support team to unlink the number.